**What's the right way to dig the generated file's ID out of the response after an Agent Skill runs? I'm on the Claude Python SDK with `code_execution_20260521`.**

Walk `response.content` and filter on two type checks. The outer block must be a `bash_code_execution_tool_result`, since the code execution tool runs Skill code through its Bash sub-tool. That block's `content` must have the type `bash_code_execution_result`. The output items are one level deeper, in `block.content.content`, and you read `file_id` from each:

```python
file_id = None
for block in response.content:
    if block.type == "bash_code_execution_tool_result":
        if block.content.type == "bash_code_execution_result":
            for output in block.content.content:
                file_id = output.file_id
```

Here `response` is the result of your Messages API call. The loop parses the result types of current code execution tool versions, and it leaves `file_id` holding the last ID found.